"What's new in Claude: Turning Claude into your thinking partner" is an article about the Claude apps that Anthropic published on November 20, 2025. It reviewed features that Anthropic had shipped over the previous few months, naming memory, voice and file creation among others. Anthropic's claim in the article was that these features, taken together, add up to something bigger: Claude as a thinking partner.